Whether an admin has to enter a hostname while connecting GitLab to Claude Tag depends on where GitLab is hosted. Teams on GitLab SaaS have no hostname to type, while teams with a self-managed instance, which must be reachable from the public internet, add their instance's hostname manually. The difference comes from the **Allowed websites** list on the **Advanced** tab of the **Connect GitLab** form, where `gitlab.com` is already filled in.